# Office hours transcript: why a knitting chart came back garbled

*A student building a craft app with Claude Haiku 4.5 on the Claude API brought a bad transcription to a mentor.*

**Student:** It misread the printed instructions and miscounted the stitch symbols. Should I report it?

**Mentor:** Reporting is step three. Step one is confirming the image is clear, high-quality, and the right way up. What are you sending?

**Student:** A 3840x2160 photo, saved as JPEG by the phone app, then compressed again by my server.

**Mentor:** Two issues. Claude Haiku 4.5 is on the standard tier, so that photo is downsized to 1456x819 px, and small print might become less legible. Try pre-resizing, cropping, or both.

**Student:** I could crop down to the text alone.

**Mentor:** Not if it costs you the symbol key. Text should be legible and large enough, but don't discard important visual context just to enlarge it.

**Student:** And the JPEG step? It made requests faster.

**Mentor:** Lossy formats, JPEG or lossy WebP, make requests smaller and can lower latency. They can also add artifacts that harm performance, especially over multiple passes like yours. Heavy JPEG compression can make text difficult to read. Inspect the exact file that goes to the API.

**Student:** What if I send tiny tiles instead?

**Mentor:** Images under 200 pixels invite mistakes or hallucination, as do rotated or low-quality ones. Also expect the symbol count to stay approximate, since many small objects are hard for Claude Haiku 4.5 to count precisely.

**Student:** And after the image is fixed?

**Mentor:** Step two is prompt engineering. If the problem persists, flag the output with thumbs up/down in claude.ai or contact support at https://support.claude.com/.